**Briefing for reviewers: skill, agent and command edits in claude-for-legal**

This briefing covers what to look for when reviewing prompt files in anthropics/claude-for-legal, a Claude Code plugin marketplace of legal plugins. The rules come from the repository's root CLAUDE.md.

**Required frontmatter.** The metadata that a file needs depends on its type:

- `agents/*.md`: `name` and `description`
- `skills/<name>/SKILL.md`: `description`
- `commands/*.md`: `description`

A multi-line description written with a `>` block scalar is acceptable, because `claude plugin validate` parses that form correctly.

**Canonical skill names.** Whenever a `SKILL.md` tells the user to run `/foo`, the word `foo` must be the actual name of a `skills/<foo>/` directory. The `customize` and `cold-start-interview` skills deserve particular attention on this point. A shortened name such as `/triage`, standing in for `/use-case-triage`, looks right in prose but is a dead command: the user types it and nothing happens. Two kinds of reference are fine as written. One is a Claude Code built-in such as `/mcp` or `/plugin`. The other is a skill in a different plugin, written as `/<other-plugin>:<skill>`.

**Formatting.** Every text file ends with a final newline, and no line carries trailing whitespace. All JSON and `.mcp.json` files use 2-space indentation. In Markdown tables the number of columns must stay consistent, while pipe-aligned columns are nice but not required, so an unaligned table is no reason to request changes.